**Q: I've got Zoom RTMS working for meetings and I'm adding webinars. I assume I just swap `meeting_uuid` for `webinar_uuid` when building the signature?**

No, keep `meeting_uuid`. The RTMS connection reference in the partner-built Zoom Plugin for Claude states that webinars still use `meeting_uuid`, not `webinar_uuid`, as the ID in the HMAC-SHA256 signature your app generates before connecting. Meetings and webinars share that field. The product that differs is Video SDK, which uses `session_id`.

One line picks the correct ID from any product's webhook payload:

```javascript
const idValue = payload.meeting_uuid || payload.session_id;
```

For a meeting or webinar, this yields `meeting_uuid`. For a Video SDK session, it falls through to `session_id`. The resulting `idValue` goes into the signed string between the client ID and the stream ID.